A people operations lead reaches the point in setup where the employee handbook is requested, but she cannot find the current file. She wants to continue without losing track of it. The `cold-start-interview` skill of the employment-legal plugin (anthropics/claude-for-legal) gives three choices for uploads such as the handbook, termination memos or jurisdiction table. She can paste the contents, share a file path, or say "skip for now." If she skips, the gap is flagged in her configuration so she can fill it later.

The skill tells Claude to actually wait after offering those choices. Waiting also applies to any question that needs more than a quick tap. Claude is to say "This one needs a typed answer — I'll wait" and not move to the next question until the user responds.